If a subagent finds two households with similar names, it doesn't pick one on its own, does it?

It doesn't. In the `/pre-meeting` skill of Anthropic's Claude for Financial Advisors plugin, the main Claude stays responsible for client identity. A `source-extract` subagent, which reads one system, returns `IDENTITY MISMATCH` with what it saw and stops when it finds several candidates or a mismatch. Claude then shows the advisor the candidates, confirms the right one and re-dispatches. A mismatch on accounts the advisor already confirmed isn't asked about again: Claude re-dispatches with the confirmed set and says the titles need not match. Before assembling anything, Claude verifies that the returned blocks agree on the household.